**Refresh versus rotation: two ways an OAuth token changes**

An `mcp_oauth` credential in a Claude Managed Agents vault (beta, header `managed-agents-2026-04-01`) holds the token that is injected when an agent connects to an MCP server. That token can be replaced by the platform or by the developer.

| | Refresh | Rotation |
| --- | --- | --- |
| Performed by | Claude Managed Agents | Your code |
| Starts when | Periodic re-resolution finds the access token expired | You send a credential update |
| Failure notice | `vault_credential.refresh_failed`, available by webhook subscription | Not part of this event |

*Refresh* is automatic. It fails when the refresh token is invalid or the OAuth server returns an irrecoverable error, and the event in the table reports exactly those cases.

*Rotation* is an explicit call. In the Python SDK the credential ID is positional, and `vault_id` and `auth` are keyword arguments:

```python
client.beta.vaults.credentials.update(
    credential.id,
    vault_id=vault.id,
    auth={
        "type": "mcp_oauth",
        "access_token": "xoxp-new-...",
        "expires_at": "2099-12-31T23:59:59Z",
        "refresh": {"refresh_token": "xoxe-1-new-..."},
    },
)
```

Notice the two levels. `type`, `access_token` and `expires_at` are direct keys of `auth`, whereas `refresh_token` goes one level down, inside `refresh`.

The update call has a narrow reach. It accepts new secret values, a new `display_name` and, on environment variable credentials only, a new `injection_location`, the object that says whether a secret is substituted into request headers, the body or both. That object merges field by field, so `{"body": false}` leaves `header` as it was.

Sessions that are already running need no restart after a rotation. Re-resolution happens periodically during a session and picks up the new secret. It carries archival, deletion and changed injection locations into live sessions in the same way.